**Waiting for Claude to finish using its tools**

A scheduled Go job asks Claude to prepare a morning briefing with the help of a few tools, and it has no use for the intermediate messages. It needs the runner to keep going until Claude gives its final response, then hand that response over:

```go
briefing, err := runner.RunToCompletion(context.Background())
if err != nil {
    log.Fatal(err)
}
```

After the error check, `briefing` holds a `*BetaMessage`. In the Anthropic Go SDK's beta tool runner, the method with this behavior is `RunToCompletion`.